A finance director at a mid-sized manufacturer wants her team to ask Claude about the company's numbers, but she wonders whether a junior analyst's requests would follow the same access rules that apply to him in their planning software, which is Cube.

The Cube Software listing in the Claude marketplace on claude.com addresses this directly. It brings Cube financial context into Claude so that users can analyze performance, model scenarios and move decisions into action. According to the listing, the user's Cube permissions are enforced on every request, so the analyst's questions run under his own Cube permissions.

To set it up, the director opens the Cube Software page in the Claude marketplace and selects "Add to Claude," a link that opens in a new tab.